A cloud architect at a logistics company ran nearly everything on Amazon Web Services (AWS) and wanted her developers to build with Claude through that same provider. Her question was whether the complete set of Anthropic's developer features could be reached from the AWS side.

Anthropic's changelog answers this with the announcement "Claude Platform on AWS is now generally available." The entry states that AWS customers can now use the full Claude Platform through AWS. For the architect, this meant her team could sign in with AWS IAM, review activity in CloudTrail, and see the charges on one AWS invoice. The offering includes the Messages, Files, and Message Batches APIs, along with Claude Managed Agents, Agent Skills, tool use, and code execution.